Real estate listings in one agency's system hold pictures in three states: freshly taken by an agent, already published on the web, and floor plans consulted again and again. The developer converts everything to one format by hand and wonders whether that is necessary.

On the Claude API it is not. An image goes to Claude as an `image` content block, and the block's `source` can be any of three types:

```python
{"type": "base64", "media_type": "image/png", "data": image_data}  # embedded in the request body
{"type": "url", "url": image_url}                                  # hosted online
{"type": "file", "file_id": file_id}                               # returned by the Files API
```

Fresh photos fit base64, published ones fit a URL reference, and floor plans fit the Files API, where an image is uploaded once and referenced many times. The choice disappears on Amazon Bedrock and Claude Models on Google Cloud (Google managed), where base64 is the only source available.